**Frontmatter size limit in Claude Code**

Frontmatter is the block at the top of the file for a skill, command or agent. Since Claude Code 2.1.340, a skill, command or agent that comes from a project or a plugin does not load if its frontmatter is over 64 KB. The `/status` command names the file when this happens.